**Two round trips or one? I owe Claude an answer to `wait`, and I also have the finished output of `train_model`.**

One. With async tools on Claude's Messages API, Claude calls `wait` when it has nothing to do until a running call reports. The same `user` message can answer that call and deliver the late result, which is the delayed output of a call you first answered with `status: "running"`. Use two `tool_result` blocks:

```json
[
  { "type": "tool_result", "tool_use_id": "toolu_02", "content": "A result arrived." },
  { "type": "tool_result", "tool_use_id": "toolu_01", "content": "Job 5: training finished." }
]
```

Here `toolu_02` is the wait call and `toolu_01` is the earlier `train_model` call. `A result arrived.` is Anthropic's recommended wording, which the API doesn't check. The wait answer can't be a running result.